**When to use inventory-planner**

The inventory-planner skill, from Anthropic's Small Business plugin, is intended for any moment when stock comes up. Its description lists trigger requests including "what do I need to reorder," "am I going to run out," "how much cash is sitting in the warehouse," "what is not moving," and "draft a PO for my supplier." The skill's premise is that stock is cash the owner already spent. It holds that the two common failures, running out of wanted items and holding unwanted ones, both appear in the sales history well before they become a problem.